An airline loyalty app has retired its old email-drafting job, and a developer wants to see which Claude machine identities remain and retire the one that job used.

These identities are service accounts in Workload Identity Federation (WIF): the non-human identities, with `svac_` IDs, that federated tokens act as. Claude Platform's Admin API lists and archives them, given an OAuth token with the `org:admin` scope. In the Python SDK, the result of `list` goes straight into a `for` loop, and `archive` takes the account's ID:

```python
client = anthropic.Anthropic()

for account in client.organization.service_accounts.list(limit=20):
    print(f"{account.id}: {account.name}")

archived = client.organization.service_accounts.archive(
    "svac_01ABCDEFabcdef0123456789XY"
)
print(f"archived_at: {archived.archived_at}")
```

The archive call returns the service account object, which carries an `archived_at` field that he can log.